**Q: What can I call an Anthropic federation rule, and why might I get a 409 when I create one with Terraform?**

The required `name` argument of `anthropic_federation_rule`, in the Anthropic Terraform provider (public beta), is a slug identifier: lowercase letters, digits and hyphens. A valid value looks like this:

```terraform
name = "prod-deploy-pipeline"
```

The name has to be unique within the organization, and a duplicate name returns 409. If you see that status, check whether another federation rule in your organization already uses the same name, and pick a different slug. For wording that doesn't fit a slug, the resource has a separate optional `description` argument that takes free text.